**Getting a certificate from a new CA onto every MCP tunnel install**

Each install of a Claude Enterprise MCP tunnel needs a renewed server certificate when the certificate authority (CA) behind your supplied certificate changes. Hold off on that rollout until an Owner has helped you add the new CA to the tunnel. With the CA added, issue the renewal from it, skip no install, and verify the result against the new `ca.crt`. The procedure "Replace the CA of your server certificate" calls this rollout "Deploy a certificate from the new CA".